**Do old links and caps return if a Linked billing app is re-created?**

Former customers are not reconnected automatically, and their monthly spend caps are not brought over, when a developer who deleted a Linked billing app wants to bill them again. The deleted app can't be restored. The way back in the Claude Platform OAuth beta is to create a new app and ask every customer to link to it. Expect a new client ID, and expect the app to start out in testing.